# Troubleshooting the Ruby MCP chatbot client

These entries cover `client.rb` from the Model Context Protocol (MCP) "Build an MCP client" tutorial, docs version 2026-07-28, which calls `claude-haiku-5-5` with the Anthropic Ruby SDK.

**The API rejects the request that follows a tool call.** Check how the assistant turn is replayed. The `claude-haiku-5-5` model thinks adaptively unless told otherwise, so its responses can contain thinking blocks. Those blocks have to be returned exactly as received, with their signature, or the follow-up request is rejected. The private helper `assistant_content` handles four block classes:

```ruby
def assistant_content(response)
  response.content.filter_map do |block|
    case block
    when Anthropic::Models::TextBlock
      { type: "text", text: block.text }
    when Anthropic::Models::ToolUseBlock
      { type: "tool_use", id: block.id, name: block.name, input: block.input }
    when Anthropic::Models::ThinkingBlock
      { type: "thinking", thinking: block.thinking, signature: block.signature }
    when Anthropic::Models::RedactedThinkingBlock
      { type: "redacted_thinking", data: block.data }
    end
  end
end
```

**An answer ends with "[Stopped after 10 tool-use turns]".** The query used all the turns that `MAX_TOOL_TURNS` (10) allows, and Claude's last response still included an `Anthropic::Models::ToolUseBlock`. The text of that last response is shown, but the tools it requested were never executed.

**The tool list prints, and then the program stops with "No ANTHROPIC_API_KEY found."** The connection to the MCP server succeeded. The client looks at the key only after connecting, and it exits when the value is nil or empty. Set it as the message suggests, with `export ANTHROPIC_API_KEY=your-api-key-here`.

**Only "Usage: ruby client.rb <path_to_server_script>" appears.** No server path was supplied. The entry point reads the path from `ARGV[0]` and exits with status 1 when there are no arguments.